**A deadline that falls before the review date**

An environmental scientist, Lucía Ferreira, sent Anthropic her request for free research credits in the middle of the month. Her conference submission is due in ten days, and she keeps checking for a decision so that she can run her analysis with Claude.

Anthropic evaluates submissions to its AI for Science Program on the first Monday of each month, a schedule that helps it manage the program sustainably. An application sent mid-month therefore waits until the first Monday of the next month.

The schedule does not stop Lucía from working. Applicants for whom this timeline is a significant obstacle can simply purchase API credits in the interim. She can create a Claude Console account, which gives immediate API access to the Claude model family, buy credits, and finish her analysis while the application awaits evaluation.